A grants officer at a public agency uses Claude Desktop in Claude for Government. Every Monday she pastes the same long paragraph of rules into a new chat: which columns to check in an application summary, how to order the findings, which headings to use. She keeps the paragraph in a notes file and sometimes forgets a line.

What she has built by hand is a skill. In Claude Desktop for Claude for Government, a skill is a set of instructions, optionally with scripts and resources, that Claude loads when a task matches it. She teaches Claude the review workflow once, keeps it as a skill, and reuses it each week instead of pasting the rules again. Creating her own skill depends on her administrators allowing members to do so.